Batch pricing on Claude Platform means a 50 percent discount against standard API prices for everything used through the Message Batches API. Input tokens, output tokens and any special tokens all qualify. Extended output, the beta that raises a batch request's `max_tokens` cap to 300,000 through the `output-300k-2026-03-24` header, is billed at this same standard batch pricing rather than at a rate of its own.